A platform engineer is watching a fix run of the Claude Security plugin for Claude Code and wants to see where the agent notes its decision on each finding she selected, and what that file looks like.

The file is `patches.json`, the working record written by the Security Lead agent. It goes into the patch working ground, a folder under the report directory:

```
<report dir>/.claude-security-run/patch-<ts>/patches.json
```

Its shape is a single object with a `units` array, and the array holds one entry per selected finding. Abbreviated to two fields per entry, it looks like this:

```json
{
  "units": [
    { "id": "F1", "status": "patch_written" },
    { "id": "F3", "status": "declined" }
  ]
}
```

If she selected three findings, she should see three entries. She will not find the file after the run, because the whole working ground is removed once the products are written.